**A faulty Claude Code permission rule you can't edit**

Some permission rule warnings in Claude Code can't be cleared by the person running the session, because the rule is defined in the organization's managed settings. The right step is to send the warning row or message to the maintainer of those settings. Two labels identify this case: the full "is not matched by file permission checks" warning gives its source as `managed policy settings` in parentheses, and the rule's details in `/permissions` read `From enterprise managed settings`.